A freelance web developer asks Claude Code, Anthropic's coding agent, about a project and notices that it opens a dozen source files without stopping. Then it pauses and asks for approval before changing one of them. He wonders whether something is inconsistent, and how much of his disk it can see.

This is the expected behavior. Claude Code reads what it is given access to. Reading files inside the working directory doesn't raise a permission prompt, so exploring the project goes quickly. Three things are gated by permission prompts: editing files, running shell commands, and touching anything outside that directory.

So when the developer asks it to run the build, rewrite a stylesheet, or look at a file in a neighboring folder, he should expect a prompt asking for his approval.